A volunteer treasurer at a community theater has inherited a PostgreSQL database from the person who built the ticketing system. He wants a simple inventory of what it contains before he goes looking for last season's sales.

The query he needs appears in the `/explore-data` skill, part of Anthropic's Data Analyst plugin. It is the skill's pattern for listing all tables in a PostgreSQL schema when a data warehouse is connected:

```sql
SELECT table_name, table_type
FROM information_schema.tables
WHERE table_schema = 'public'
ORDER BY table_name;
```

The query reads from `information_schema.tables` and returns two columns, the name of each table and its type. The `WHERE` clause limits the list to the schema called `'public'`, and the results come back sorted by table name. With that list, the treasurer can choose a table and run `/explore-data` on it for a full profile.